**What Claude's citations feature combines with, and the exception**

The citations feature of the Claude API attaches supporting passages from supplied documents to Claude's claims. It does so by interleaving citation blocks with the text output. That interleaved shape does not fit the strict JSON schema constraints of structured outputs, so the two features cannot be used together. Other API features have no such conflict: citations work with prompt caching, token counting and batch processing, among others.